**`web_search_tool_result_error` codes (Claude Messages API)**

`web_search_tool_result_error` is the object that appears as the `content` of a `web_search_tool_result` block in place of an array of search results. Its `error_code` field has six possible values in the Claude Messages API:

- `invalid_tool_input`
- `unavailable`
- `max_uses_exceeded`
- `too_many_requests`
- `query_too_long`
- `request_too_large`

```json
{"type": "web_search_tool_result_error", "error_code": "query_too_long"}
```